Admitting participants automatically, or otherwise controlling who is admitted, likely takes more than editing the Zoom Meeting SDK's UI. Host controls are likely needed, and in some cases the REST API as well. Behind this is a distinction between host or account meeting settings on one side and SDK client behavior on the other. The Zoom plugin for Claude applies that distinction to waiting room and admission flow questions in its Meeting SDK forum-questions reference.